Building a dispatch assistant for a courier company, Amara needs her code to tell whether the model has given a plain answer or is asking her program to run a function.

The Claude Messages API response carries a `stop_reason` field and typed content blocks. In the Claude Cookbook "Tool choice" notebook (published May 15, 2024), which ran `claude-haiku-5-5` through the Anthropic Python SDK, the response asking for a tool had `stop_reason='tool_use'`. It contained a `ToolUseBlock` of type `tool_use` holding an `id`, the tool's `name` (`calculator`) and its `input` (`{'num1': 4, 'num2': 2}`). The response that replied in text, with no tool call, had `stop_reason='end_turn'`.

Amara can branch on that field:

```python
if response.stop_reason == "tool_use":
    for block in response.content:
        if block.type == "tool_use":
            print(block.id, block.name, block.input)
```

The loop checks each block's type because Claude Haiku 5.5 may return a thinking block first.